A quarterly model tab, refreshed annual projections, a revised discounted cash flow (DCF) valuation and an updated comparable-company (comps) analysis make up the spreadsheet that may accompany an earnings update. Producing that XLS file is not mandatory, but if Claude builds one, these four pieces should be in it. The requirement comes from Step 14 of the earnings-analysis skill, part of the earnings-reviewer plugin in Anthropic's anthropics/financial-services GitHub repository.